**`videosdk-windows-dotnet-desktop-framework-quickstart`: WPF sample projects**

`videosdk-windows-dotnet-desktop-framework-quickstart` is the folder that holds the WPF sample in the UI Integration Guide for Zoom Video SDK Windows, part of the Zoom plugin in Anthropic's knowledge-work-plugins repository. The WPF sample is made of two projects. `ZoomVideoSDK.Wrapper` is the C++/CLI bridge between the native C++ SDK and C#, and it contains `ZoomSDKManager.h` and `ZoomSDKManager.cpp`. The WinForms sample shares this same wrapper. `ZoomVideoSDK.WPF` is the C# WPF application itself. The guide gives the folder's location as `C:\tempsdk\videosdk-windows-dotnet-desktop-framework-quickstart\`.